Halfway through a setup script, Amara's network call hung and timed out. She is a freelance automation consultant, and she cannot tell whether the host rule she was adding was saved or lost. She worries that trying again will leave a duplicate.

For Create Bundle Domain in the beta Claude Tag organization API, resending is safe. A Bundle Domain is a rule in a Bundle that allows or blocks requests, and it is created with:

```
POST /v1/organizations/claude_tag/bundles/{bundle_id}/domains
```

After a timeout or a 5xx error, the request can be sent again. If the first attempt had already stored the Bundle Domain, the retry returns 409, so Amara's script can read a 409 on retry as a sign that the rule was stored.

Create Bundle behaves differently: resending it makes a second Bundle, so there she should wait briefly and list the Bundles first.